**Reading the time of a webhook event in the Claude API beta**

To learn the moment at which a webhook event such as `deployment.paused` occurred, look at the outer level of the Claude API beta webhook payload. The time is given there as text, not as a number: an RFC 3339 timestamp string with format `date-time`, so it should be parsed as such. The field that holds it is `created_at` on the `BetaWebhookEvent` object.